**Checklist: moving a Claude Code self-hosted runner to 2.1.345**

The Claude Code 2.1.345 changelog listed several changes for the self-hosted runner, some of them marked breaking. Check each of these before upgrading.

1. **Access to `--base-dir`.** On macOS and Linux, who can edit this folder changed (breaking). Another sandboxed session must either start in the folder or allow it in user or managed settings.
2. **Health of `--hooks-dir`.** If this folder hangs or errors for 60 seconds, the runner or a session can now fail to start (breaking).
3. **Prompt flags in a wrapper.** Text that a wrapper passes with `--system-prompt` or `--append-system-prompt` is added to the server's prompt. Use the flag's `-file` form to replace that prompt. This breaking change took effect in 2.1.283.
4. **Git behind a proxy that inspects TLS.** For Anthropic-managed git, set `GIT_SSL_CAINFO` to the proxy's CA file. Since 2.1.283, `GIT_SSL_NO_VERIFY` may no longer be enough (breaking).
5. **Stop time.** With `--push-outcome-on-release`, a slow push can hold its session for up to 15 minutes. Give a runner at least 110 seconds to stop.
6. **Liveness probe.** On-demand runners keep trying to register, and `/healthz` doesn't answer while they do. Give the probe two minutes or more.
7. **Duplicate hooks.** Background hooks in the host's `settings.json` now run even if a project lists the same hook. List each hook in one place, or it can run twice.
8. **Alert patterns.** Log lines that alerts may match changed. Look for these strings, the first of which appears when a runner exits:

```text
account workload drained
RefreshToken call:
IssueSessionToken call:
```